Clicking **Run check** in the console on a self-hosted Claude Managed Agents server starts a risk detection check now, without waiting for the daily run. Risk detection has Claude review agent sessions for risky behavior and return findings. Each finding shows three things: what the agent did, the evidence, and a recommended fix.